**Getting Claude to go on without adding a message**

When a turn on a message thread has paused, the developer doesn't need to write a filler message to get it moving. Message threads are a beta Messages API feature in which later requests carry only new messages. In the SDK thread helper, a send call with no messages resumes a `pause_turn` response. Ruby developers call `send_message()`, Go and C# developers call `Send()`, and the name elsewhere is `send()`.